**Workspace membership is lower stakes than org membership, so those Admin API calls aren't restricted, right?**

They are restricted too. In a Claude Console organization, changes to a workspace's members alter who has access, so the Admin API counts them as *sensitive actions*, which should be sent with an access token that has the `org:admin` scope. All three write operations are covered:

```
POST   /v1/organizations/workspaces/{workspace_id}/members
POST   /v1/organizations/workspaces/{workspace_id}/members/{user_id}
DELETE /v1/organizations/workspaces/{workspace_id}/members/{user_id}
```

The first adds someone to the workspace, the second changes an existing workspace member's role, and the third removes a member from it. An API key of any type can't perform them by default, just as it can't invite someone to the organization.